A fitness coach is stitching several short generated clips into one casual, creator-style ad for his online program. He has limited time and wonders which part of each clip's prompt deserves the most care.

The opening image does, according to the first-frame reference in the QuickDesign skill, which is part of the anthropics/claude-plugins-community repository. The reference concerns multi-segment UGC videos made with the Seedance video model, and it says that what matters is where each segment starts visually. At a cut, the viewer's eye snaps to wherever frame 1 of the next segment lands, and that frame becomes the new shot. For the coach, the practical step is to decide what the first frame of each segment shows and write it as a still composition, for example "Medium shot framing chest-up, eye-level".